Typing `/` and a name in any Claude chat is how a salesperson calls up the ready-made instructions that come with the Sales plugin, provided the plugin has already been added. Entering the following, for instance, runs the instructions for summarizing a call:

```
/call-summary
```

Each such saved set of instructions covers a single task, and Claude calls it a skill.